**Qodo left a pile of review comments on my pull request, and I'd rather not copy each one into Claude Code by hand. Is there some way to pull them in and work through them?**

The Qodo plugin for Claude Code has a skill for this, named qodo-pr-resolver. It fetches Qodo's AI-generated review comments on the pull request of your current branch. You start it with:

```
/qodo-pr-resolver
```

Once the comments are in, you have two ways to fix the issues. Working interactively lets you take them one by one, and batch mode handles them all at once. Either way, the feedback gets resolved without leaving the agent session.